A freelance developer is about to join a long meeting and wonders how much would have to be cached again if his conversation's cache lapses before he returns. Claude Code v2.1.251 or later supplies the figure to a status line script, the program that reads session JSON on stdin and prints the bar at the bottom of the terminal. `prompt_cache.recache_tokens_if_cold` is the number of tokens the next request re-caches if the cache has gone cold by then, meaning the cached prefix has passed its lifetime.

```bash
input=$(cat)
echo "if cold: $(echo "$input" | jq -r '.prompt_cache.recache_tokens_if_cold // "?"')"
```

The fallback is needed because the field is `null` right after a compaction or a clearing of old tool results, until the next request records the rewritten conversation's size.